Say your team has written a support app on the Messages API, and the app needs tools from a Model Context Protocol (MCP) server that isn't public. An agent running on Claude Managed Agents could face the same gap. For anything you build with those two, the option to choose is MCP tunnels on Claude Platform. Access isn't automatic, because the feature is in research preview there and must be requested.